**Q: What can I honestly promise about spend in the opening rounds of a Claude model × effort staircase walk?**

You can promise a bound on the first probe only. The walk enters at the top tier's low-effort cell, which is that tier's cheapest cell, so its budget is bounded.

What follows a fail has no such limit. Later steps are restricted to cells projected to cost less than the incumbent, the cheapest cell so far that cleared the quality floor. Before the first pass no incumbent exists, so moving right along the top row to higher effort is cost-unbounded by construction. That exposure is the price of using the top row to test whether savings are available at all.